**Q: We're switching one of our Claude Platform customers from zero data retention to Enterprise Frontier Safeguards. I figured I'd email our account team, re-mark the customer right away, and reroute traffic this afternoon. Any reason not to?**

Yes, the move has two waits built in. First, you need your Anthropic account team's answer that you can mark this customer for Enterprise Frontier Safeguards (EFS) before you go on. Sending the email isn't enough, because the steps that follow, including removing the old mark and marking again, end the customer's zero data retention (ZDR).

The second wait comes after the new mark. Check the customer's status, and move their requests to a workspace with EFS on only once Anthropic has approved the user profile.